The "Parameter Paradox" is one of the core concepts of scientific-problem-selection, a skill in the Bio-Research plugin of Anthropic's knowledge-work-plugins GitHub repository. It concerns how many parameters of a research project are fixed. Fixing too many causes brittleness, and fixing too few causes paralysis. The skill places the sweet spot at fixing ONE meaningful constraint.